**GitHub repository setup for a Long-Horizon Coding Agent fork**

GitHub repository setup is the stage of the Long-Horizon Coding Agent demo's deployment checklist where a new fork gets its target repo, workflows and secrets. The deployer creates the target repository (written as `<GH_OWNER>/<GH_REPO>`), uploads all `.github/workflows/*.yml` files, and sets four repository secrets:

- `AWS_ACCESS_KEY_ID`
- `AWS_SECRET_ACCESS_KEY`
- `AWS_AGENTCORE_ROLE_ARN`
- `GITHUB_TOKEN`, which is usually auto-provided

The checklist appears in LEARNINGS.md of Anthropic's archived repository anthropics/riv2025-long-horizon-coding-agent-demo.